**A text-or-image union in the beta Messages API**

Text and image are the only two options in one of the content types of Claude's beta Messages API. A value may be a text block parameter, `BetaTextBlockParam`, or it may be an image block parameter, `BetaImageBlockParam`. The union that allows either of these two objects is called `BetaContentBlockSourceContent`, and its members are listed as:

```
BetaTextBlockParam object
BetaImageBlockParam object
```